**Taking the decision away from the model default**

By default, the fate of a request whose thinking no longer matches its earlier content depends on which model with preserved thinking receives it. To decide that yourself on the Claude API, send the beta header `thinking-binding-controls-2026-08-01` and add a `block_binding` object inside `thinking`. The field you set there is `prefix_mismatch_behavior`, which governs failures of the prefix check. Leave the field out of any request that has thinking off, because combining it with `"disabled"` or `"between_tools"` returns a 400 error whichever model you call.